**Our build machines need temp files in a specific location. Can I move where Claude Code writes its own temp files?**

Yes. Claude Code 2.1.5, released January 12, 2026, added an environment variable for this purpose, `CLAUDE_CODE_TMPDIR`. It overrides the temp directory that Claude Code uses for its internal temp files, and the release described it as useful for environments with custom temp directory requirements, which matches your build machines. Set `CLAUDE_CODE_TMPDIR` in the environment where Claude Code runs. Since the variable first appeared in 2.1.5, check each machine's installed version before you rely on it:

```
claude --version
```